**Zoom Video SDK for Windows: core media capabilities**

The Zoom Video SDK for Windows is a C++ library, as described by the `video-sdk/windows` skill in the partner-built Zoom plugin for Claude. The skill says it handles joining and leaving Video SDK sessions and gives access to raw media frames, with video in YUV420 and audio in PCM. Media can also flow the other way, since an application may inject its own audio and video into a session. The library further supports sharing a screen or injecting a custom share source, and recording sessions to the Zoom cloud.